**One routine for every tool connection**

Dmitri leads a platform team and is writing onboarding notes. His engineers will connect several outside tools to Claude Code, and he expects to need a separate procedure for each.

A single procedure covers them, because the steps are the same for any MCP server. An MCP (Model Context Protocol) server is a local program or hosted service that supplies Claude Code with extra tools. You add it, check its connection status, use it in a session, and optionally clean up. With the Claude Code documentation server as the example:

```bash
claude mcp add --transport http claude-code-docs https://code.claude.com/docs/mcp
claude mcp list
claude
claude mcp remove claude-code-docs
```

The first command registers the server, the second shows its status, and the third starts the session where Claude uses it. The last one is the optional removal. Dmitri's notes should mention that some servers add a step, such as a browser sign-in.